Mei, a solutions architect, understands systems faster from a picture than from paragraphs. She keeps adding "draw it first" to her Claude Code questions about request handling and data flow, and she often forgets.

A custom output style can carry that request for the whole session. It's a Markdown file with frontmatter between `---` markers, followed by instructions for Claude:

```markdown
---
name: Diagrams first
description: Lead every explanation with a diagram
keep-coding-instructions: true
---

When explaining code, architecture, or data flow, start with a Mermaid diagram showing the structure, then explain in prose.

## Diagram conventions

Use `flowchart TD` for control flow and `sequenceDiagram` for request paths. Keep diagrams under 15 nodes.
```

Here `name` sets the style's name, and `keep-coding-instructions: true` retains Claude Code's software engineering instructions, so coding behavior stays while explanations change. Mei saves the file in `~/.claude/output-styles`. A style gives Claude instructions to follow and doesn't guarantee that something always happens.